**Every `anthropic.sessions.events.stream` span in my traces says UNSET. I assumed anything other than OK is a failure, so is my Managed Agents stream broken?**

It isn't broken. The Claude SDK's OpenTelemetry span for a Managed Agents event stream is expected to end with status UNSET. An event stream has no natural end, so when your code closes it, the SDK treats that as a cancel and does not mark it as a success. You will see UNSET on every `events.stream` span, including sessions that ran perfectly well and returned HTTP 200. An alert on "status is not OK" would therefore fire constantly. Alert only on ERROR for these spans. SDK tracing is in beta, so span names and attributes can change between versions.